**Requests still reach `api.anthropic.com`**

Traffic arriving at `api.anthropic.com` means Claude Code has not switched to Claude Platform on AWS (Anthropic's API with AWS authentication and billing). The likely cause is a provider switch that is missing or whose value isn't read as truthy. Giving `CLAUDE_CODE_USE_ANTHROPIC_AWS` the value `1` addresses that, and `/status` then shows which provider was resolved. Amazon Bedrock and Microsoft Foundry win over Claude Platform on AWS when `CLAUDE_CODE_USE_BEDROCK` or `CLAUDE_CODE_USE_FOUNDRY` is set too, so clear those:

```bash
unset CLAUDE_CODE_USE_BEDROCK
unset CLAUDE_CODE_USE_FOUNDRY
export CLAUDE_CODE_USE_ANTHROPIC_AWS=1
```